**Claude-generated material for team sessions in Miro**

Workshops, sprint planning meetings and product strategy sessions can be run on Miro boards with content that Claude produces: layouts, frames, sticky notes, images, docs, diagrams, tables and more. That is the pitch made for the Miro connector, the integration between Claude and Miro on the claude.com marketplace. The claim that such sessions become "sharper" is the listing's own wording.